A mobile banking app team reviews its Git history and sees a run of commits by `Claude <noreply@anthropic.com>`. It would like these to show the team's own bot identity, and someone has proposed a script that rewrites the author after each session.

A self-hosted Claude Managed Agents server makes the script unnecessary. Two settings decide the author on the agent's commits. `git.commit_author_name` (`CMA_GIT__COMMIT_AUTHOR_NAME`) supplies the name and defaults to `Claude`. `git.commit_author_email` (`CMA_GIT__COMMIT_AUTHOR_EMAIL`) supplies the address and defaults to `noreply@anthropic.com`.

```yaml
git:
  commit_author_name: App Maintenance Bot
  commit_author_email: bot@example.com
```

They come as a pair: set the name together with the email address, even if you only care about changing one of them. Put both in the server's YAML settings file, then restart the servers. With Docker Compose, run `docker compose restart cma-server` and check that `docker compose ps cma-server` shows `healthy`.